Claude Desktop v5.11492.5, released on 2026-11-13, bundled Claude Code 2.1.325. The two builds before it, v5.11492.2 (also 2026-11-13) and v5.11492.0 (2026-11-12), each shipped with Claude Code 2.1.321. For people who administer SSH hosts, the release notes of v5.11492.5 and v5.11492.2 named the same SSH helper version, `87375cc7c944eb9d45c8d9267edc70a4b4827961`, so the helper stayed the same between those two releases while the bundled Claude Code version moved forward.